Should every tool call be wrapped in an exception handler? A backend engineer at a grocery delivery company asks this while connecting a merchant agent to her inventory service, worried that one bad call will crash the whole turn.

In the reference executor of the `anthropics/commerce-agents` repository, `execute` never raises an exception. Problems come back as results, in two forms. A tool that fails returns an error result. A call held by a gate, meaning a code check on a write such as staging accepting only listing ids the session has already seen, returns a normal result that names the gate.

So her code inspects the result that comes back. The commerce-trust-safety skill in the commerce-builder plugin states this rule under the heading "Refuse in the result, and keep the surface fixed", and notes that a rule inside a tool call holds on all three runtime paths, which share one executor.